A backend developer, Oyelaran, is defining types for a nightly job that copies his organization's invitations from the Claude API into a database. His draft treats the response as a bare array and guesses that the list has ended whenever a page looks short.

List Invites (`GET /v1/organizations/invites`, in the beta organization API) returns an object with four top-level fields. `data` is the array of `BetaOrganizationInvite` objects. `first_id` and `last_id` hold the first and last IDs in that array, and each is either a string or null, so his types must allow null. `has_more` is a boolean indicating whether more results exist in the requested page direction, which replaces his guess.

With the invite objects elided, the shape is:

```
{
  "data": [ ... ],
  "first_id": "first_id",
  "has_more": true,
  "last_id": "last_id"
}
```